**Q: Experienced with eval hill-climbing for quality. Why wouldn't the same loop handle a latency goal on my Claude app by itself?**

Because the loop makes one change per round, it can't test changes in combination. Cutting latency calls for a dedicated latency search: measure model, effort and thinking together, then try the other changes in combination on the best of those configurations.

The hill-climb loop keeps two jobs in that project. It supplies saved state, so the history survives interruptions. It also climbs prompt-text changes, which should start once the latency search has fixed the model and effort. Where the two procedures disagree, for example on the quality bar or on noise handling, the latency optimization's rules win.